**Go SDK: `Agents.New`, `Sessions.New` and `Environments.New` are all there, but I can't find `Sessions.Resources.New`. How do I attach a repo?**

Look for `Add`. The Claude Managed Agents (beta) operation that attaches a resource to a session is AddResource, and the SDKs name the method after it instead of following the usual create pattern.

- Go: `client.Beta.Sessions.Resources.Add`
- Python and TypeScript: `client.beta.sessions.resources.add` (not `create`)

Underneath, the method calls `POST /v1/sessions/{session_id}/resources`, which attaches a `file` or a `github_repository` to the session. It does not cover `memory_store` resources, which attach only when the session is created. Sessions in self-hosted environments reject `file` and `github_repository`, so a repo cannot be attached there. The other Go methods on session resources are `Get`, `Update`, `List` and `Delete`.